The Leadfeeder connector for Claude includes five enrichment tools. Two cover company enrichment jobs: `create_company_enrichment_job` and `estimate_company_enrichment_job`. Two more cover jobs that find contact data: `create_find_contact_data_job` and `estimate_find_contact_data_job`. The fifth is `enrich_ip`. Leadfeeder's marketplace listing says a user can ask Claude in plain language to enrich the companies visiting their website with the right contacts.